**Q: Do I have to run Claude Opus 5 at high effort for code review? I figured that anything cheaper would miss bugs or make them up.**

No. Review accuracy on Claude Opus 5 holds at lower effort settings (effort is the parameter that controls how much the model thinks). That supports a two-stage workflow: a fast pass at review time, followed by a more thorough pass later.

On quality, Claude Opus 5 reviews code with high precision and high recall. Recall means that it finds real bugs at a high rate per pass. Precision means that what it flags tends to be genuine: its additional findings are mostly real issues rather than false positives. "Mostly" still leaves room for an occasional false alarm.